**Q: What's the full list of methods for a meeting event listener in the Zoom Windows Meeting SDK?**

The interface is `IMeetingServiceEvent`, declared in `SDK/x64/h/meeting_service_interface.h`. According to the Virtual Method Implementation Guide in the partner-built Zoom plugin from Anthropic's `knowledge-work-plugins` repository, it requires 9 methods: `onMeetingStatusChanged`, `onMeetingStatisticsWarningNotification`, `onMeetingParameterNotification`, `onSuspendParticipantsActivities`, `onAICompanionActiveChangeNotice`, `onMeetingTopicChanged`, `onMeetingFullToWatchLiveStream`, `onUserNetworkStatusChanged` and `onAppSignalPanelUpdated`. The first eight are cross-platform. The ninth, `onAppSignalPanelUpdated`, is Windows-only but must be implemented on Windows. The same guide warns that required methods differ between SDK versions.